When a policy is revised, engineers using Claude Code need the new version to reach their sessions. Anthropic's AI-native SDLC playbook describes the path: edit the written instructions, get sign-off from the policy owner, and each engineer receives the update automatically the next time a session starts. The playbook pairs this with a check that the instructions load when they should, done by phrasing the relevant task to Claude several different ways and confirming the load every time. Both steps belong to its procedure for skills, the `SKILL.md` folders that encode institutional knowledge.